During a lunchtime demo, a senior partner raises his hand. If he pastes in a draft brief and gets a revision back, do his words end up teaching future versions of the AI?

The CIO FAQ in Anthropic's Claude for legal adoption roadmap asks the same thing, "Is our data used to train Claude's models?", and answers: "No. Anthropic does not train on inputs or outputs from Enterprise Plan accounts using Claude.ai or Cowork." Inputs are what he sends, such as the draft, and outputs are what Claude returns, such as the revision. Both are covered. This answer is written about Enterprise Plan accounts and about two products, Claude.ai (web and desktop chat) and Claude Cowork (the desktop application), so the presenter should quote it with those conditions attached.